File creation and editing in Claude covers Word docs, spreadsheets, presentations, and other file types, which Claude can generate and edit. Visual and interactive content is a related Claude capability that produces charts, diagrams, interactive web apps, and visual outputs. In a Claude Enterprise organization, administrators have controls over the features that generate visual content.